Claude Mythos support for keep-tail compaction varies across cloud platforms. This Messages API beta summarizes older turns and keeps recent ones word for word. Amazon Bedrock lists Mythos 5.1 and Mythos 5. Amazon Bedrock (bedrock-runtime) lists Mythos 5.2 and Mythos 5.1. Claude Models on Google Cloud (Google managed) and Microsoft Foundry (hosted on Anthropic) each list Mythos 5.2, 5.1 and 5. Two platforms, Claude Platform on AWS and Microsoft Foundry (hosted on Azure), have no Mythos model on their lists for the feature.